Two memories in the same Claude API memory store never share a location, but two locations that differ only in letter case, such as `/P` and `/p`, count as separate. Locations are arranged as a hierarchy of slash-separated segments, as in `/projects/foo/notes.md`. In the beta memory object, this hierarchical, case-sensitive value, unique within its store, is the `path` field.